`claude-fable-5-1` is the model ID of Claude Fable 5.1, the earliest Claude model to verify returned thinking blocks against the conversation they came from. This verification is called the prefix check and belongs to preserved thinking. Because Claude Fable 5.1 runs it, the model is suitable for testing whether thinking in kept turns stays valid after compaction, a beta feature of the Claude API that summarizes older messages.